An enterprise architect is skeptical of machine-generated application designs. He expects improvised structure that his team would have to untangle, and he wants to know how security is treated and who controls the data. The Claude marketplace listing for Pega Blueprint, an AI-powered application design tool that connects to Claude via MCP, speaks to each point. According to the listing, Blueprint designs follow established architectural patterns rather than ad-hoc structure. It also states that security and governance are built into the foundation of the designs, and that data is kept under the customer's control. These are the listing's own claims about the product. The architect can go over a generated design himself, since the result can be reviewed conversationally in Claude before it is carried into the Pega Platform for build.